**I inherited a service that sends `files-api-2025-04-14` on every file request to Claude. Is it about to break, or can I leave it alone for now?**

You can leave it. The Files API is out of beta and needs no beta header, but migrating off `files-api-2025-04-14` is optional. Requests that send it keep working and keep returning the beta response shapes, so the integration continues to run until you change it.

Be deliberate when you do remove the header, since that switches those requests to the current shapes. For example, the list response changes from `{ data, has_more, first_id, last_id }` to `{ data, next_page }`, so pagination code needs updating at the same time. New integrations can skip the header entirely.